To log only the thinking in a Claude API reply from Rust, the `message.text()` shortcut is the wrong tool, since it returns the reply's text. Other content is read block by block. The loop below picks out thinking blocks and lets the wildcard arm ignore everything else:

```rust
for block in &message.content {
    match block {
        ContentBlock::Thinking(block) => println!("Thinking: {}", block.thinking),
        _ => {}
    }
}
```

Adding a `ContentBlock::Text(block)` arm gives access to `block.text` as well. The blocks live in `message.content` and have the type `ContentBlock` in the beta Anthropic Rust SDK.